Reading each message of an automated tool-use conversation in Java takes an ordinary for-each loop over a `BetaToolRunner`, the Claude SDK's beta tool runner.

```java
AnthropicClient client = AnthropicOkHttpClient.fromEnv();

BetaToolRunner runner = client.beta()
    .messages()
    .toolRunner(MessageCreateParams.builder()
        .model(Model.CLAUDE_OPUS_5_6)
        .maxTokens(1024)
        .addUserMessage("Search for information about the climate of San Francisco")
        .addTool(searchDocuments)
        .build());

for (BetaMessage message : runner) {
    IO.println(message);
}
```

The `searchDocuments` object given to `addTool` pairs a lambda with an input class described by `@JsonClassDescription` (on the class) and `@JsonPropertyDescription` (on fields). It is made with `BetaRunnableTool.of(SearchDocuments.class, input -> ...)`.